Preparing for a replacement of the ECDSA signing key on the beta Access Transparency transparency log follows two schedules. With your own verifier, act early, entering the new key's fingerprint and the date of the switch in advance. With Anthropic's released tool, act on the switch date itself. A scheduled run of a release that lacks the key in use ends with exit status `1`, and this stops once you run the release of `axt-verify` that matches.